The chief operating officer of a young robotics company has a draft that promises a new hire "a meaningful ownership stake" and says nothing more. He suspects the candidate will reply with questions, and he wants to know what to spell out.

The `/draft-offer` skill in Anthropic's HR plugin (`knowledge-work-plugins` repository) gives this tip for offers: "Be specific about equity". It names three things to state, which are the share count, the current valuation method and the vesting schedule, meaning the timetable on which the shares become the employee's. The skill's compensation table has a row for two of them:

```markdown
| **Equity** | [X shares/units], [vesting schedule] |
```

He supplies all three details when running `/draft-offer`, so that the offer can state the valuation method as well.